**Q: Writing tests for our Claude compaction code. Which bugs won't the API catch for me?**

Two history-swap bugs in on-demand compaction (beta header `compact-2026-09-04`) can pass with no error:

1. **A later request omits the `compaction` block.** Claude receives no summary. On models with preserved thinking, this also invalidates thinking produced since the swap, along with earlier thinking unless you resend the full history.
2. **Summarized messages remain after the block.** The API sends them to Claude a second time. On models with preserved thinking, the thinking inside those messages and after them is invalidated.

Assert in your tests that each post-compaction request starts with exactly one block and contains none of the summarized messages. Summarized messages left in front of the block are the case that does fail, with a 400 `compaction_block_misplaced`.